**Q: After my MCP client collects the input a server asked for, do I just send the answers on the first request's id and wait for the result there?**

No. In the Multi Round-Trip Requests (MRTR) flow of the 2026-07-28 Model Context Protocol specification, the first request has already been answered, by the server's response asking for more input. Your client sends a retry, which is a new request. It repeats the original request params and adds the input the server requested, so the answers never travel alone.

The specification's example shows the ids clearly. The initial request goes out with id 1, the retry goes out with id 2 carrying the params plus the requested input, and the final result comes back on id 2.